**Briefing: the Excalidraw plugin in the Claude marketplace**

The Claude marketplace on claude.com lists a plugin named Excalidraw, at claude.com/marketplace/plugins/excalidraw-app-demo. Its one-line summary reads "MCP for creating interactive hand-drawn diagrams in Excalidraw." MCP stands for Model Context Protocol, and the listing identifies this plugin as the official Excalidraw MCP app.

**Purpose.** According to the listing, the app allows a user to build interactive visual applications right in Claude. The user asks Claude for a diagram, and Claude creates it in a hand-drawn style using Excalidraw.

**Interactive features.** Two capabilities are named alongside the diagrams. The first is smooth viewport camera control, where the viewport is the part of the diagram that is in view. The second is interactive fullscreen editing.

**Tools.** The app provides five tools, which the listing gives by name and in this order:

1. `read_me`
2. `create_view`
3. `export_to_excalidraw`
4. `save_checkpoint`
5. `read_checkpoint`

All five names are written in lowercase, with underscores between the words. Two of them begin with `read_`, namely `read_me` and `read_checkpoint`. Two of them end in `_checkpoint`, namely `save_checkpoint` and `read_checkpoint`. Only `export_to_excalidraw` carries the name of Excalidraw itself.

**Adding it.** The marketplace page for the Excalidraw plugin carries an "Add to Claude" link, which opens in a new tab.